Kenji's unattended Claude Code job, started with `claude --permission-mode dontAsk`, keeps refusing to let Claude pose a clarifying question, even though he added an allow rule for it. He suspects a typo in the rule.

The rule isn't at fault. The `dontAsk` mode denies these calls where a prompt would otherwise appear:

- Calls matching explicit `ask` rules.
- The built-in `AskUserQuestion` tool, even if allow rules match it.
- Connector tools that the organization set to `ask`, in sessions where that setting reaches Claude Code.
- MCP tools marked `_meta["anthropic/requiresUserInteraction"]`, because their approval card needs an answer this mode can't collect.

Kenji's case is the second item, so no allow rule for `AskUserQuestion` will change the result. He should put the details Claude needs into the task up front.